**Briefing: Claude Code on third-party cloud platforms, versions 2.1.94 to 2.1.98**

Teams that run Claude Code, Anthropic's agentic coding tool for the terminal, through a cloud provider or an API key were affected by four changes in this run of releases.

*Google Vertex AI.* Version 2.1.98 introduced an interactive setup wizard for Vertex AI. To reach it, a user chooses "3rd-party platform" on the login screen. The wizard then guides the user through GCP authentication, project and region configuration, credential verification, and model pinning.

*Amazon Bedrock.* Support for Amazon Bedrock powered by Mantle arrived in version 2.1.94. It is turned on with an environment variable:

```bash
export CLAUDE_CODE_USE_MANTLE=1
```

*Default effort.* The same 2.1.94 release moved the default effort level from medium to high. The change covered users with an API key, users on Bedrock, Vertex or Foundry, and users on Team and Enterprise plans. Anyone in those groups who wanted a different level was pointed to the `/effort` command, which controls it.

*API guidance.* Claude Code includes a skill invoked as `/claude-api`. The changelog entries for both 2.1.97 and 2.1.98 record that this skill was updated so that it covers Managed Agents alongside the Claude API.

For an administrator comparing the two cloud additions, the entry points differ. The Vertex AI addition is a guided flow that starts at login, whereas Mantle support on Bedrock is a setting placed in the environment. The 2.1.94 effort change applied to users of both providers.